Claude Sonnet 4.6's lifecycle on Claude Platform comes down to two dates and one label. The release took place on February 17, 2026. Retirement will happen not sooner than February 17, 2027, which makes that date a lower bound rather than a scheduled shutdown. The label in between is "Active (legacy)": the model is still available, while Claude Sonnet 5.6 is the current Sonnet model.